**I had Claude write an NDA review as a doc and told the deal owner to take a look, but she says she can't open it. Isn't it visible to my team automatically?**

No. A review written in Claude Docs stays closed to other people until you share it. Open the doc, click **Share**, and give edit access to the people who should work on it, such as the deal owner. Claude Docs is the feature that lets you share a review and edit it with your team directly in Claude. Once your colleague has access, she can read the recommendation and leave questions for you in comments.